A hotel's PHP dashboard should display the folder in which the concierge agent finds its saved notes. The collection is called "Room Service & Bar", and the developer's first attempt, replacing spaces with hyphens, prints a path that doesn't match.

In Claude Managed Agents on the Claude API, an attached memory store (beta, persistent text documents) is mounted under `/mnt/memory/` in the session's sandbox. The directory name is a slug of the store's display name: lowercase, with every run of non-alphanumeric characters collapsed into one hyphen. "Demo Memory" thus mounts at `/mnt/memory/demo-memory/`.

The dashboard shouldn't reimplement that rule. The session's memory-store resource reports the exact location, and code should read it from there. PHP and Java call the field `mountPath`, C# and Go call it `MountPath`, and elsewhere it is `mount_path`. Amazon Bedrock mounts no such directory.